Contractors using a renovation estimator get lumber, plumbing and permit figures from three slow lookups. They want each figure on screen as it lands, but the lumber number often appears only at the end.

With async tool calls on the Claude API, Claude can report on one call and then use the `wait` tool for another. That report is text before a tool call, which on some models can arrive as an empty `thinking` block.

The fix is a send-to-user tool, one whose job is to deliver a message to the user. The developer declares it in `tools` on the first request, as with `wait`. The system prompt tells Claude to use it for such reports and to reply in ordinary text when no call is running. Delivery becomes more likely but not certain: Claude can still write text and then call `wait`.